"It isn't in the list," reports an admin at a solar installer who was asked to remove the old link between a quoting agent and the company's internal pricing server. The Claude Console is open on a staging workspace, while the link was created in production.

The link is an MCP tunnel, which routes traffic to MCP servers in a private network and is in research preview on Claude Platform. Tunnels are workspace-scoped: each one belongs to the workspace that was selected when it was created. To retire this one, open the MCP tunnels page:

```
platform.claude.com/workspaces/default/resources/mcp-tunnels
```

In the sidebar's workspace picker, select the workspace that holds the tunnel, here the production one. Then open the tunnel's row menu and select **Archive**. The tunnel stops accepting connections immediately, and archiving is permanent.